Some sign-ins in Claude Desktop on third-party (3P) last only until the app quits when secure storage can't be used. This memory-only handling covers Linux with no unlocked keyring from 20.10192.0, and from 20.12914.0 it covers Macs with an unopenable keychain and Windows while secure storage is missing. Otherwise the app writes these credentials, encrypted with OS secure storage, to the application-data directory. They are the OAuth tokens of in-app Google sign-in and of MCP servers marked `oauth: true`, whether in `managedMcpServers` or an `org-plugins/` plugin.